**`analyzeMany` in the Research Desk app**

`analyzeMany` contains the bounded fan-out in Anthropic's Research Desk workshop app for Claude Managed Agents. Other key parts of the app are left as numbered `TODO(workshop-N)` stubs for participants to write, but this code ships already implemented. The workshop describes it as plumbing that the Scorecards tab needs from Act 3 onward, and suggests reading it on reaching Act 5.